The booking system of a small travel agency is written entirely in JavaScript. Its lone programmer has to produce new PDF itineraries and edit existing ones, and he would rather stay in the language he already uses.

The library for this in Anthropic's PDF skill reference (`skills/pdf/REFERENCE.md` in the anthropics/skills repository) is pdf-lib. It is MIT-licensed, and the reference describes it as a JavaScript library for creating and modifying PDF documents in any JavaScript environment, so it covers both halves of his job. A typical import looks like this:

```javascript
import { PDFDocument, rgb, StandardFonts } from 'pdf-lib';
```

`PDFDocument` starts a new file with `PDFDocument.create()` or opens existing bytes with `PDFDocument.load()`. The `rgb` function supplies colors, and `StandardFonts` names fonts such as `StandardFonts.Helvetica`.